Some prompts to Claude Cowork return something usable, while others hand the work straight back to the person who asked. Anthropic says small details in the request turn "here's a rough start" into "here's the thing, done." Task choice matters as well, since a pattern marks the tasks that fit well, and knowing it lets a user identify further candidates independently. Both topics, along with a few tasks worth handing off, are taught in Anthropic's webinar "Claude Cowork in an Hour: Where do I start?"